Porting a tool-using Claude agent from Python or Go to Rust changes who drives the loop. In those two languages, as in TypeScript, C#, Java, PHP and Ruby, an SDK helper can execute each tool Claude requests and send the result back automatically. A Rust version writes that cycle by hand as a manual tool-use loop, because the helper, the beta tool runner, does not exist in the Claude API's Rust SDK.